Staff at a regional newspaper use Macs with standard accounts, which have no administrator rights. The systems administrator, Aisha, is about to roll out Claude Desktop, and she doesn't want to walk from desk to desk typing her password whenever the app has an update.

The choice of installer settles this. For Macs whose users have standard accounts, she deploys the `.pkg` of Claude Desktop 7.37095.0 or later, so that updates install with no administrator prompt. Both details matter: the format is the `.pkg`, and the version is 7.37095.0 or newer. Aisha checks the version number of the package in her software repository, replaces it if it is older, and sends it to the enrolled Macs through the newspaper's standard software-distribution mechanism, after pushing the app's configuration profile through her MDM (device management tool).